To see live spend information for the requester behind a spend limit increase request that is still `pending`, retrieve that request from the Claude API. As long as the request remains `pending`, the beta Get Spend Limit Increase Request endpoint returns a live summary for the requester at the period of the request. The response field that carries it is `spend_summary`.